**Q: Someone described Claude Approvals to me as "CODEOWNERS but smarter." Fair summary?**

Yes, that is the comparison Anthropic itself makes. Claude Approvals is a beta agent in Claude Ship that applies an approval policy, which the team writes as a file in the repository. Where the policy permits it, Claude can approve routine changes on its own. For certain scenarios, the policy can instead require deeper sign-off from a person. Teams can also have Claude Approvals weigh a variety of signals when it decides. These include findings from Code Review, Claude Ship's pull request reviewer, and classifiers that the team defines itself using natural language.